The Scribe skill in the partner-built Zoom plugin (anthropics/knowledge-work-plugins) gives starting values for browser microphone pseudo-streaming, the pattern of sending short audio chunks to Zoom Scribe as repeated file uploads. The recommended chunk size is `5 seconds`, with `5-10 seconds` as the acceptable range. For concurrency, the skill suggests `2-3` chunks in flight at once. It frames these figures as values to begin with, for a pattern meant only for lightweight demos or rough incremental transcripts.